A systems administrator at a university library has just applied a Terraform configuration that connects Anthropic to the library's internal MCP servers. He now searches the resource's attributes for the secret that goes with the new connection and finds nothing.

Nothing has gone wrong. The resource he used is `anthropic_beta_tunnel` from the Anthropic Terraform provider, which manages an MCP tunnel, a way for Anthropic to reach MCP servers inside a private network. A tunnel does have a token, but that token is not an attribute of the resource, so Terraform does not store it. The read-only attributes he can see are `archived_at`, `created_at`, `domain` and `id`.

To obtain the tunnel's token, he has to go outside Terraform and get it from the Console or from the API.